The IT administrator at a chain of bookshops keeps an internal staff directory and wants it to follow changes to people's Zoom accounts. New hires arrive, details change, seasonal workers are switched off and on again, and some accounts are removed entirely.

Zoom covers these changes with user webhook events, notifications that it sends when something happens to a user. The webhooks reference in the Zoom plugin, a partner-built Claude plugin in anthropics/knowledge-work-plugins, lists five of them:

- `user.created`: user created
- `user.updated`: user updated
- `user.deleted`: user deleted
- `user.activated`: user activated
- `user.deactivated`: user deactivated

The administrator maps each to a directory action. `user.created` adds an entry, `user.updated` refreshes it, and `user.deleted` removes it. Because deactivation has its own event, `user.deactivated` and `user.activated` can flip a status flag for the seasonal workers instead.